**Q: Once I install the Claude app, can it read every channel in our Slack workspace?**

It can't. The Claude Slack app reads and posts only in direct messages and in channels it has been added to, and the install alone puts it in no channel at all. To read a channel's full history, Claude has to be added to that channel first.

One exception is worth knowing about: workspace search can surface content from public channels, just as it can for any Slack app that holds the search scope. So Claude may come across public-channel content through search without being a member, but the complete history stays out of reach until it's added.